**Recognized and unrecognized pinned IDs in Claude Code's `/model` picker**

A recognized ID is the exact ID of a model Claude Code knows, such as its Anthropic API ID or a provider's or gateway's form of it, with or without `[1m]`. When such an ID is pinned on a third-party provider, the picker row shows the model's name by default and its default description includes the pinned ID: `us.anthropic.claude-sonnet-4-5-20250929-v1:0` reads `Sonnet 4.5`. Any other ID shows raw unless a `modelOverrides` entry maps a model to it. Microsoft Foundry deployment names are never recognized.